**Choosing a different starting effort for the default model**

An administrator of Claude Desktop on third-party (3P) can have the default model begin at an effort level other than Anthropic's recommendation, while the remaining models in the picker stay at their recommended levels. The chosen level isn't always used as written. If the default model lacks that level, or if the level exceeds the `maxEffort` ceiling on the model's `inferenceModels` entry, Claude Desktop steps down to the nearest lower level that the model offers. The key for this starting level is `defaultModelEffort`.